S3 Object Lock off, versioning on: that pair is part of the configuration to expect on a bucket holding Claude's Sealed Safety Data. Public access is blocked, and `BucketOwnerEnforced` disables ACLs. For default encryption, the bucket points to its KMS key by key ARN and enables S3 Bucket Key. All of these values come from the setup file for customer-owned storage on Amazon S3, which the Claude Console provides as part of the Enterprise Frontier Safeguards (EFS) beta.